A geriatrician joining a trial's design team wants to know whether the treatment will work as well in her older patients as in younger ones, and what the protocol can promise on that question. In Anthropic's clinical-trial-protocol skill, this falls under subgroup analyses, protocol Section 9.4.7. Their purpose is to explore whether the treatment effect is consistent across groups of participants. The skill describes them as hypothesis-generating, not confirmatory, so a result in older patients would suggest a question without settling it.

The skill lists subgroups to be named in advance: age (<65 years vs ≥65 years), sex, race/ethnicity, baseline disease severity, and disease-specific groups such as biomarker status (positive vs negative), disease stage (early vs advanced) or prior treatment (yes vs no). A final slot allows further pre-specified subgroups relevant to the intervention and indication.